**Changing workspace caps with AWS credentials**

Olu's company uses Claude through AWS. He copied a command that sends an Anthropic API key to `api.anthropic.com`, but what he holds is an AWS access key, secret and session token.

On Claude Platform on AWS, Set Workspace Rate Limits (beta organization API) uses a regional host and SigV4 request signing instead of a Bearer API key:

```bash
curl https://aws-external-anthropic.$AWS_REGION.api.aws/v1/organizations/workspaces/$WORKSPACE_ID/rate_limits/$RATE_LIMIT_ID \
    -H 'Content-Type: application/json' \
    -H 'anthropic-version: 2026-10-21' \
    --aws-sigv4 "aws:amz:$AWS_REGION:aws-external-anthropic" \
    --user "$AWS_ACCESS_KEY_ID:$AWS_SECRET_ACCESS_KEY" \
    -H "x-amz-security-token: $AWS_SESSION_TOKEN" \
    -H "anthropic-workspace-id: $ANTHROPIC_AWS_WORKSPACE_ID" \
    -d '{"limits": [{"type": "fast_itpmca", "value": 0}]}'
```

`--aws-sigv4` and `--user` sign the request with his AWS keys. The session token goes in `x-amz-security-token`, and `anthropic-workspace-id` carries `$ANTHROPIC_AWS_WORKSPACE_ID`. The path and the `limits` body match the call on the Claude API.